**Exit code `4294967295` on Windows**

`4294967295` is an exit code that the native Claude Code build on Windows can return right after a turn completes. If that exit happens at a turn boundary, with no message waiting and no background task running, the VS Code extension closes the session quietly and doesn't show `Claude Code process exited with code N`. The user's next message resumes the conversation. Before v2.1.273, the extension displayed the error for this exit at every turn boundary, although nothing was lost.